**Q: Adding a second EFS bucket in the same AWS account. Can I just extend the existing Terraform folder and share the KMS key?**

The shared account is allowed, but the shared folder isn't. For customer-owned storage in Enterprise Frontier Safeguards (EFS, in beta), one AWS account can hold several Amazon S3 buckets, even when they belong to different Anthropic organizations. Every bucket needs its own Terraform folder or, if you deploy with CloudFormation, its own stack.

As for the key, each Anthropic organization needs a bucket and a KMS key of its own, so two organizations can't share either one. Anthropic recommends a dedicated account that holds only the one bucket. In a shared account, anyone who can create IAM roles or has wide S3 and KMS permissions can read and delete files and cut off Anthropic's access.